Leaving a deposition, a litigator has five small chores in mind: note what the witness conceded, record his hours, enter the parking cost, put the follow-up meeting on the calendar, and tell the client how it went. He wonders whether Claude can enter these for him or only read what is already on file.

The answer turns on his firm's plan. The 8am MyCase plugin connects Claude to MyCase, 8am's legal practice management software. On the Advanced MyCase plan, Claude can also add and update records, such as creating tasks, events, notes, time entries and expenses, or sending a message to a client through the MyCase client portal. If his firm is on that plan, he describes each chore in plain language and Claude makes the entry as him, under his existing MyCase permissions. Deleting records still has to be done in MyCase.